**Running Claude Code in an evaluation harness without command tools**

An evaluation harness that should run Claude Code without WebFetch and without the built-in tools that execute commands or code can use restricted mode, available from v2.1.248. It is switched on with `--restricted`:

```bash
claude --restricted -p "query"
```

If the evaluation depends on one of those tools, listing that tool by its own name in `--tools` preserves it. Harness authors should also account for an exception: any hooks, plugins, or MCP servers supplied through flags remain able to run commands.